An IT administrator has been emailing staff a document of instructions for writing incident summaries, then emailing corrections whenever it changes. She wants everyone she manages in Claude for Government to have the same version inside Claude Desktop.

She can distribute it as a skill, a set of instructions Claude loads when a task matches. She uploads the skill in the admin portal, either on its own or inside a plugin. Whichever she chooses, members receive the skill in a plugin. That shapes maintenance: to revise the incident summary skill she updates the plugin, and to retire it she removes the plugin. Members who want a delivered skill changed ask their administrators.